**Q: Before I append a user message to an unfinished Resumable Messages turn with no token, can I leave the assistant blocks exactly as they came back, or does something need stripping?**

Some blocks have to go. When you ask Claude to continue without a resumption token in Resumable Messages (beta on the Claude Platform), check for two kinds:

- `server_tool_use` and `mcp_tool_use` blocks: remove one when it has no result and isn't a skipped call. A block that has its result stays, and so does a skipped one.
- `connector_text` blocks: remove one when neither a tool call nor a `fallback` block follows it.

Finish this cleanup before you send the request with the new `user` message.